Version 2.1.246 of the Claude Code CLI became the copy bundled inside Claude Desktop on 2026-08-25. Anyone matching a bundled command-line version to a desktop release can trace 2.1.246 to the update whose General notes reported the change. That update was Claude Desktop v1.37937.1.